**Decision guide: where an offer letter goes in Phase 6 of job-post-builder**

The job-post-builder skill in Anthropic's Small Business plugin (GitHub repository anthropics/knowledge-work-plugins) settles the delivery of an offer letter through a short series of questions.

**Did the user choose DocuSign in Phase 1?** If not, the DocuSign routing does not apply. It belongs to Phase 6 alone and depends on that earlier choice. If the user did choose it, the skill has Claude in Chrome operate the DocuSign interface, sparing the owner the manual work.

**Did the browser flow reach the end?** Then the envelope, the DocuSign item containing the letter and its recipients, stays a draft. The skill's hard rule is that it is saved as a draft and never sent, and the phase stops at "Save as draft" until the user explicitly confirms two things: that they have reviewed the envelope, and that they want it sent. The stated reason is that an offer reaching a candidate before the owner has read it cannot be recovered.

**Is DocuSign unavailable, or did any step in the browser fail?** Claude is instructed to draft an email through the connected mail connector, either Gmail or Microsoft 365. The offer letter goes in as an attachment, along with a note to upload it to DocuSign manually. The user must see this draft before it is sent. In the skill's words, the fallback "does not lower the approval bar; it is the same gate reached a different way."

**Did the email path fail as well?** The skill counts the `.docx` file on disk as a complete outcome. Claude is to say that the routing did not happen and hand over the file.